A designer who writes code wants the road trip planner quickstart (anthropics/claude-quickstarts) to display a kind of agent activity it currently ignores. Her first idea is to add a small mapping just for live updates and leave the page-load code alone. The project's CLAUDE.md rules that out. A single fold in `src/lib/transcript.ts`, one function that walks the Claude Managed Agent session's events and turns them into what the chat renders, handles both history on first paint and live state during streaming. If a new event type should render, it goes into that fold and not into a second mapping. Her change therefore belongs in `transcript.ts`, where it applies to a freshly loaded conversation and to a streaming one alike.